The `study-plan` skill in Anthropic's claude-for-legal Law Student plugin draws its subject list from one of two places. For the bar, it reads the NCBE subject outline for the student's exam format, which may be NextGen, traditional UBE or state-specific. For a class, it uses the syllabus. The student is then asked "any subject I should add or drop?" Once the list is set, the weakest subjects get the most priority and more sessions, while the strongest get the least priority and are still reviewed but not drilled heavily.